Blood contamination in a non-blood sample shows up in single-cell RNA-seq data as counts from hemoglobin genes, a check that is particularly important for tissue samples such as brain or liver. To select those genes while leaving out Hbp1/HBP1, gene names are matched against `^Hb[^(p)]` or `^HB[^(P)]`. The share of a cell's counts from the matched genes is the hemoglobin content metric in the scverse guidelines of the single-cell-rna-qc skill, found in the bio-research plugin of Anthropic's knowledge-work-plugins repository.